Two models get fast mode, Claude's higher output speed option, through the Messages API on four platforms but through Managed Agents on none. The four are Microsoft Foundry (hosted on Anthropic), the Claude API, and both versions of Claude Models on Google Cloud, Anthropic managed and Google managed. Microsoft Foundry (hosted on Azure) is absent from that set. The models with this pattern are Claude Mythos 5.2 and Claude Fable 5.2, and their status on each of the four platforms is available.